**I had the impression that context editing is the go-to fix once an agent session gets lengthy. Did it win in Anthropic's testing?**

It did not. On the long variant of Anthropic's triage agent job, run on Claude Sonnet 5 on August 19, 2026, context editing cost 4% more than the baseline. Because changes under 10% were counted as no change, that result reads as a tie. The baseline used prompt caching and input trimming (image resizing and tool search) and cost $1.09 USD a run. The two levers that lowered spend were the prune, at 39% less, and compaction, at 32% less. Each figure is the mean of three runs at Claude Sonnet 5's list prices, with thinking left at the model's default.